Changing CMEK keys in place isn't possible in Claude. A workspace or organization with a customer-managed encryption key (CMEK) can't switch to a different key or go back to having none. What remains depends on the product. Claude Platform customers can create a new workspace, with a different key or with no key, and move their traffic to it. Claude Enterprise offers no way to change keys or stop using CMEK within the organization.